Hyun-woo manages infrastructure for a mapping company that reaches Claude through Google Cloud (Anthropic managed). He has to clear out a key configuration nobody uses and is unsure which address and credential apply in that setup.

On Google Cloud (Anthropic managed), the Delete External Key endpoint is called through `claude.googleapis.com`. The URL contains his Google Cloud project, followed by the usual `/v1/organizations/external_keys/` path and the External Key's ID. The Bearer token is a gcloud application-default access token:

```bash
curl https://claude.googleapis.com/v1/projects/$ANTHROPIC_GOOGLE_CLOUD_PROJECT/locations/global/claudeOrganization/invoke/v1/organizations/external_keys/$EXTERNAL_KEY_ID \
    -X DELETE \
    -H 'anthropic-version: 2026-10-21' \
    -H "Authorization: Bearer $(gcloud auth application-default print-access-token)"
```

He sets `ANTHROPIC_GOOGLE_CLOUD_PROJECT` and `EXTERNAL_KEY_ID` first, and the embedded `gcloud` command prints the token inline. The request is rejected if any workspace still references the config.